**Chat Emoji tag, Zoom Team Chat API**

Chat Emoji is the group (OpenAPI tag) of three Zoom Team Chat API operations that handle custom emojis. The partner-built Zoom plugin in anthropics/knowledge-work-plugins inventories them in its `team-chat.md` reference, which mirrors Zoom's official API Hub OpenAPI document. Paths are relative to the base URL `https://api.zoom.us/v2`. One operation lists custom emojis, one adds a custom emoji, and one deletes a custom emoji by its file ID.

```
GET    /chat/emoji           listCustomEmojis
POST   /chat/emoji/files     addACustomEmoji
DELETE /chat/emoji/{fileId}  DeleteCustomEmoji
```